`Microphone access is denied` is a Claude Code voice dictation error resolved by granting microphone permission in system settings. On macOS, open System Settings → Privacy & Security → Microphone and enable your terminal app. On Windows, open Settings → Privacy & security → Microphone and turn on microphone access for desktop apps. On either platform, finish by running `/voice`, the command that enables dictation, once more.